**Our Go code uses `option.WithFederationTokenProvider`, and ops overrides it in emergencies by exporting `ANTHROPIC_API_KEY`. Does that trick survive the upgrade?**

It doesn't. In v1 of the Anthropic Go SDK, `ANTHROPIC_API_KEY` and `ANTHROPIC_AUTH_TOKEN` won over `option.WithConfig`, `option.WithProfile` and `option.WithFederationTokenProvider`, which is what your runbook depends on. In v2, a single credential option passed to `anthropic.NewClient` is used as it is, and no credential is read from the environment or from a profile on disk. Exporting the variable will leave the client on your federation token provider. The variables are consulted only when you pass no credential option, so an override needs your code to choose which one option it hands to `NewClient`.